**A revoked CA and the installs that still depend on it**

A revoked certificate authority (CA) stops working for a Claude Enterprise MCP tunnel immediately: requests fail on every install that still uses it. The failure lasts until one of two things happens. An Owner adds the CA to the tunnel again, or you replace the CA. Each CA replacement procedure carries this warning at its revoke step, which comes only after a test tool call through the tunnel passes.